**`invalid_request_error` on `/v1/chat/completions` in linked billing**

`invalid_request_error` is what `error.type` contains when `/v1/chat/completions` refuses a linked billing request (Claude Platform OAuth, beta). The informative field is `error.code`, which holds the error type, such as `billing_error`. Specific codes like `linked_organization_spend_limit_reached` aren't sent on this endpoint. Match on HTTP status together with `error.code`. Because the two `402` errors are indistinguishable here, and the `403` errors are too, follow the guidance for every error that fits. A `401` for an access token is different: it has the `/v1/messages` form.